**Decision guide: does Pydantic's Logfire plugin fit a project?**

Pydantic makes a plugin called Logfire, which is available through the Claude marketplace. Three questions help in checking a project against what the plugin's listing describes.

**1. Is the application written in Python?**
The plugin is described as adding Logfire observability to Python applications. No other language appears in its description, so a Python codebase is the case that it addresses.

**2. Is observability the goal?**
Observability means being able to follow a running application's behavior through the data that it emits. Bringing Logfire's observability into the application is the purpose that the listing gives for the plugin.

**3. Which libraries does the project use?**
The plugin offers auto-instrumentation, meaning that the reporting for a supported library is put in place automatically and not coded by hand. Its listing names FastAPI, httpx, asyncpg and SQLAlchemy, followed by the words "and more."

**Reading the answers**

- A Python service that uses FastAPI and SQLAlchemy matches two of the named libraries directly.
- A Python application that depends on httpx or asyncpg also falls within the named set.
- A Python project built on some other library is an open case. The phrase "and more" shows that coverage goes past the four names, but the listing does not say which additional libraries are included, so support for a specific one has to be confirmed separately.
- A project in another language is outside what the listing describes.

The plugin's page is at claude.com/marketplace/plugins/logfire, where Pydantic is credited under "Made by."